A developer working on a textbook reader wants to highlight diagrams on the page. She uploads each chapter to Claude as a PDF file, asks for diagram boxes, and finds no dependable way to place the results in her viewer.

With Claude's PDF support, each page is rasterized (converted to a pixel image) on the server, at dimensions the developer does not control. The coordinates refer to that server-made image, so they cannot be reliably mapped back onto the page.

For coordinate work on PDF content, she changes the pipeline. She rasterizes the pages to images herself, pre-resizes each image to the size Claude would process for her model's resolution tier, and sends those images through the Claude API. She asks for pixel coordinates explicitly. Because the image she holds then matches the one Claude processes, the returned boxes map one-to-one onto it.